A long-lived static token is one way to give an agent's MCP server a vault credential through the beta Anthropic Terraform provider, but it's the second choice for some services. Check whether the service supports OAuth first. Where it does, configure the `anthropic_beta_vault_credential` resource with a refresh token instead, using the preferred kind of credential, `mcp_oauth`.